**Q: New at this company, and Claude Code printed the line below. Did I misconfigure something?**

```text
Model "claude-opus-4-8" is restricted by your organization's settings. Using claude-sonnet-4-6 instead.
```

The restriction comes from your organization. Either an admin disabled that model in the claude.ai admin console, or your organization's managed settings exclude it. Managed settings can do so through an `availableModels` allowlist that leaves the model out or a `deniedModels` list that blocks it.

The second half of the notice names the model your session uses instead, here `claude-sonnet-4-6`. Run `/model` to pick among the models your organization allows, or ask your admin to enable the restricted one.